When Claude is uncertain about the present state of an employment law or cannot verify it, the instruction is to admit that and flag it for an attorney to verify, never to state an unconfirmed rule. A confirmed rule gets one paragraph, tied to a pinpoint cite of the controlling statute, regulation, wage order or case, along with its effective date and any recent amendment, indexing or litigation. Anthropic's wage-hour-qa skill, in the employment-legal plugin of anthropics/claude-for-legal, sets this out under the heading "Research before answering".